**Is there an update method for Claude Tag bundle targets?**

*I can call `update` on a Claude Tag bundle's domains, so I figured targets would work the same way. I can't find `targets.update` in the Anthropic TypeScript SDK. Am I looking in the wrong place?*

You're in the right place, but that method doesn't exist. Targets are a sub-resource of a bundle, managed through the beta namespace `client.beta.organization.claudeTag.bundles.targets`, where `client` is your SDK client. It has four methods:

- `create` adds a target to a bundle.
- `retrieve` fetches one target.
- `list` returns a bundle's targets.
- `delete` removes a target.

The neighboring namespace `client.beta.organization.claudeTag.bundles.domains` has those same four method names plus `update`, for a total of five. Only domains get that fifth method.